**Q: My `list_tools()` and `call_tool()` methods are done in the Claude Academy course "Introduction to Model Context Protocol". I was going to run `mcp_client.py` again for the end-to-end test. Is that the right file?**

Running `mcp_client.py` only exercises the client's own test harness. For the complete flow across the client, the Model Context Protocol (MCP) server and Claude, start the main application:

```
uv run main.py
```

Then ask a question that needs a tool, for example:

```
What is the contents of the report.pdf document?
```

In the course's walkthrough of this question, Claude decides to use the `read_doc_contents` tool. The application executes that tool through the MCP client, the result goes back to Claude, and Claude replies to you.